A data analyst at a sales training firm pulls details for hundreds of Zoom meetings by their identifiers. Most lookups work, but a handful come back as missing, and she notices that each of those identifiers begins with a slash.

The partner-built Zoom plugin in anthropics/knowledge-work-plugins covers this in its common-fixes table for the Zoom REST API. For "404 Meeting not found", it says to check UUID encoding and to double-encode meeting UUIDs that start with `/`. Double-encoding means applying `encodeURIComponent` twice before the UUID goes into the URL:

```javascript
// UUID starts with / or contains // → double-encode
const uuid = '/xyzAbC123==';
const encoded = encodeURIComponent(encodeURIComponent(uuid));
fetch(`https://api.zoom.us/v2/meetings/${encoded}`, { headers });
```

The code comment extends the rule to UUIDs containing `//`. Wrong encoding is one of several causes the plugin lists; the meeting may also be deleted, expired or requested with an invalid meetingId.